**The seven steps of `aia-generation`**

The `aia-generation` skill in Anthropic's ai-governance-legal plugin proceeds in seven steps:

1. It reads the team's practice profile (a `CLAUDE.md` file) and confirms the impact assessment house style is populated.
2. It picks the fast or full risk track from governance tier and use case characteristics.
3. It runs a conversational intake rather than a form.
4. It classifies the system under each regime in the regulatory footprint, covering tier, prohibited-practice exposure and applicable obligations, citing primary sources.
5. It writes the assessment in house style.
6. It diffs the assessment against the AI policy commitments.
7. It produces the output.